# Outlook data and the end of a sign-in in Claude for M365

Claude for M365 treats Outlook differently from its other Office apps when a sign-in ends. At a sign-out or an account switch, the add-in deletes Claude for Outlook data from the browser storage it is using on the device. Conversations in Excel, PowerPoint, and Word are unaffected, and memory notes are kept. The deletion is permanent, since no server holds a copy from which to restore.

Four groups of data are removed:

1. Saved Outlook conversations, together with their attachments.
2. The writing style guide, scratchpad, saved edits to drafts, and draft preferences held in the `claude-mail-style` store.
3. The text in the Writing style field, and whatever text Claude added to the Outlook Instructions field.
4. All contents of the `claude-office-snipped-results` store except the time of that deletion.

An account switch happens when a different Claude account opens Claude for Outlook and the previous account left conversations or writing style data behind. The outcome depends on the user's choice. "Delete and continue" removes the previous account's data. "Use another account" signs out and deletes nothing. Because everyone who uses the storage shares the Writing style and Instructions fields, removing the previous account's data can alter those fields for the signed-in user as well.

Two limits apply to the mechanism. The add-in notices an account switch only if the previous account was signed in on a version that has this behavior. A deletion that gets interrupted is attempted again when a task pane next opens, up to five times.